A channel removal is usually refused by the Claude Tag API while Claude is on in that Slack channel. An inherited value counts too, so a channel that has Claude on only through inheritance can still be refused. With Anthropic's Terraform provider, handle this in the first apply: on `anthropic_beta_claude_tag_slack_channel`, set `deletion_protection = false` outside `settings` and `enabled = false` inside `settings`. Skip the `enabled` change under a restricted compliance configuration. The API is a beta for Claude Enterprise organizations only.